# Data model notes: storing Claude Enterprise connector data in relational tables

These notes describe a local copy of data from the Admin API's Connectors API, which is in beta for Claude Enterprise, needs `anthropic-beta: ce-connectors-2026-09-16` on each request, and excludes organizations with HIPAA readiness enabled. All paths begin with `/v1/organizations`.

| Local table | Filled from | ID to store |
| --- | --- | --- |
| connectors | `GET /connectors` | the connector's `id` |
| role_permissions | `GET /connectors/{connector_id}/rbac_roles` | the connector's `id` |
| requests | `GET /connector_requests` | `directory_connector.id` |
| asks | `GET /connector_requests/{directory_connector_id}/requesters` | `directory_connector.id` |

**Keep two ID columns.** `{connector_id}` is a connector's `id`. `{directory_connector_id}`, used by the `connector_requests` and `connector_request_blocks` paths, is the `directory_connector.id` of a request or block.

**connectors.** Rows include connectors Anthropic added. Record whether each is on, which tools it restricts and who added it. What each custom role allows goes in role_permissions, fetched one connector at a time.

**requests and asks.** The first holds one row per connector that current members asked for, with status (`pending`, `approved` or `denied`) and who decided. The second holds one row per time a current member asked. Together they supply what the Activity Feed's `admin_request_created` activity omits: it has the requesting member as actor and doesn't name the connector.

**Members.** Any entry naming a member carries a user ID, name and email address, so one members table can serve all four.

**Feed decisions.** When importing `admin_connector_request_resolved` activities, store `resolved_count`, the number of waiting members that one decision answered. Put no foreign key from `mcp_server_id` to connectors, because it refers to the directory connector the request concerned. A strict key to requests is risky too, since decisions made in claude.ai can carry an older identifier.